An on-call tooling engineer, Bridget, runs an agent that watches a service with perhaps one incident a month. Her home-made client saves its resume position only when an incident arrives. After a long calm stretch, a reconnect claims that events were skipped, although nothing happened.

The MCP Events extension (SEP-3415, created 2026-10-05) addresses this by advancing the cursor, its opaque resume position, during quiet periods. Each delivery mode carries it on a message that already exists:

- Push: the heartbeat carries the cursor.
- Webhook: the refresh response carries it.
- Poll: it is returned on empty results.

Bridget's client should keep the cursor from these messages too. Otherwise it holds one older than the upstream's retention window, which yields a spurious `truncated: true`, the flag that signals skipped events. Reusing periodic messages this way adds no new traffic.